**"Your link shows an empty page"**

A book club host on Claude Pro keeps the reading list in a small app she made in Claude, where the titles are saved inside the app. She shared it by link. One member, not signed in, sees almost nothing. Another can read the list but can't add to it.

Both results are normal for a Claude artifact shared with "Anyone with the link." On Pro, Max, and Ultra plans, "outside your organization" means anyone other than you. Such visitors can read saved information once they sign in to Claude, but they can't change it. Signed-out visitors can't see it, so an artifact that keeps most of its content there shows little or nothing until they sign in.

Outsiders and signed-out visitors also can't see or add comments, and parts that use connected apps or Claude don't work for them.